**Q: How do I get my own color palette into the theme of a deck built with Anthropic's `pptx` skill?**

Use `scripts/apply_theme.js`, a Node module in the anthropics/skills `pptx` skill that exports `applyTheme`. It is called after `pres.writeFile()` has saved the `pptxgenjs` deck:

```js
const { applyTheme } = require("<this skill's directory>/scripts/apply_theme.js");
await applyTheme("deck.pptx", THEME);
```

The call writes the colors and the name from your `THEME` object into the deck's theme, escaping the name for XML. It is intended for structured decks, the skill's term for decks built on a theme, layouts, placeholders and sections.

The same file also runs from the command line, taking the theme as a JSON file:

```
node scripts/apply_theme.js deck.pptx theme.json
```